An IT helper at a youth club is readying mixed laptops, several lacking the programming language the board setup needs.

The m5-onboard skill (cwc-makers plugin, Anthropic's claude-plugins-official repository) tells Claude which command installs missing Python on each system:

```bash
# Windows
winget install -e --id Python.Python.3.13 --silent --accept-source-agreements --accept-package-agreements
# macOS
brew install python@3.13
# Debian/Ubuntu
sudo apt-get update && sudo apt-get install -y python3 python3-pip
# Fedora
sudo dnf install -y python3 python3-pip
# Arch
sudo pacman -S --noconfirm python python-pip
```

On Windows, if `python` is still not found, the terminal must be closed and reopened, because Windows updates PATH only in new shells. On macOS, Python 3 is usually already at `/usr/bin/python3`. If Homebrew itself is missing, the skill says Claude should install it only when the user confirms, calling it a larger commitment than winget.